# Design note: a Go dispatcher for self-hosted Managed Agents sessions

**Goal.** Empty the work queue of a self-hosted Managed Agents environment, start a new container for each session, then exit. The Go SDK's work poller supplies the items.

```go
poller := environments.NewWorkPoller(ctx, client, environments.WorkPollerOptions{
    EnvironmentID:      environmentID,
    EnvironmentKey:     environmentKey,
    BlockMs:            param.Null[int64](),
    ReclaimOlderThanMs: param.NewOpt[int64](2000),
    Drain:              true,
    AutoStop:           param.NewOpt(false),
})
for poller.Next() {
    item := poller.Current()
    if !isSession(item) { // our helper: data type must be "session"
        continue
    }
    startContainer(map[string]string{ // our launcher
        "ANTHROPIC_SESSION_ID":     item.Data.ID,
        "ANTHROPIC_WORK_ID":        item.ID,
        "ANTHROPIC_ENVIRONMENT_ID": item.EnvironmentID,
        "ANTHROPIC_BASE_URL":       os.Getenv("ANTHROPIC_BASE_URL"),
        "ANTHROPIC_WORK_SECRET":    item.Secret,
    })
}
if err := poller.Err(); err != nil {
    return err
}
```

**Option choices.** `BlockMs` is null, which makes polling non-blocking; a blocking poll would use a number between 1 and 999. `Drain` is true, so the loop finishes once nothing remains in the queue. `ReclaimOlderThanMs` lets the dispatcher recover items whose lease belongs to a dead worker. `AutoStop` would post a stop signal after the iterator exits, and it is false here because each launched container owns that call.

**Filtering.** Work items whose data type is anything other than `"session"` are skipped. The SDK's handle-item method performs the check itself, but this dispatcher launches containers directly and so carries its own test.

**Container inputs.** Five variables go in: the session ID from the item's data, the work item's ID, the environment ID, the base URL passed through from the dispatcher, and the per-session secret. The environment key stays with the dispatcher.

**Iteration.** `poller.Next()` advances, `poller.Current()` returns the item, and `poller.Err()` is checked afterward.